**Porting our tracing config from Python to TypeScript and C#. I assume `open_telemetry` and `content_mode` are spelled the same everywhere?**

They aren't. The Anthropic SDKs for TypeScript, Java and PHP spell their OpenTelemetry options in camelCase, and C# capitalizes them:

| Python | TypeScript, Java, PHP | C# |
| --- | --- | --- |
| `open_telemetry` | `openTelemetry` | `OpenTelemetry` |
| `traces.content_mode` | `traces.contentMode` | `Traces.ContentMode` |
| `traces.max_content_bytes` | `traces.maxContentBytes` | `Traces.MaxContentBytes` |
| `conversation_id` | `conversationId` | `ConversationId` |
| `tracer_provider` | `tracerProvider` | `AddSource("com.anthropic.sdk.csharp*")` |

Two C# differences go beyond spelling. You choose the tracer provider that receives the SDK's spans with the `AddSource` call shown in the last row. Also, `propagation`, which stops trace context and baggage headers from being sent, is missing from the C# SDK, although every other SDK has it.